A university department administrator has been asked to explain to colleagues what happens between typing a question and receiving one combined reply from their connected tools. The search-strategy skill of the enterprise-search plugin, published in the GitHub repository anthropics/knowledge-work-plugins, lays out the flow that Claude is told to follow.

It begins by decomposing the user query, meaning that one question is split into a query for each source: ~~chat, ~~email, ~~cloud storage, Wiki and ~~project tracker. Names starting with ~~ are placeholders, and the plugin's CONNECTORS.md file is where to check them and see which tools are connected. Those queries are then executed in parallel. Next, the results are merged, ranked and deduplicated, so repeated findings are removed. The final stage produces a synthesized answer, a single coherent response built from the combined results.